**Running on GKE and federating to the Claude API. Can the rule be limited to nodes in a single Google Cloud project?**

Yes, for identity tokens requested with `format=full`. In Workload Identity Federation, the Anthropic federation rule's `match` block controls which Google-signed tokens can be exchanged for a Claude API access token. On Google Kubernetes Engine (GKE), add a `condition` that compares the token's project ID with yours:

```text
claims.google.compute_engine.project_id == "my-project"
```

Replace `my-project` with your own project ID, and the rule is restricted to that project's nodes. Use the condition in addition to the other pins: the full numeric ID in `claims.sub`, the address in `claims.email`, and the exact `audience`.